Three questions extend a tie-out of a limited partner (LP) statement beyond its individual lines. Do the commitment, unfunded and recallable figures match the commitment register? Do all LPs' ending capitals add up to the fund's net asset value (NAV), allowing for rounding? Where next period's draft statement is available, does its beginning capital equal this statement's ending capital? These are the "Additional checks" listed in `nav-tieout`, a skill of the statement-auditor agent plugin in Anthropic's GitHub repository anthropics/financial-services.